**Three questions a fallback leaves behind, and the data that answers each**

Server-side fallback moves the retry of a refused request from your code into the Claude API. You set the `fallbacks` field and send the `server-side-fallback-2026-07-01` beta. When a safety classifier refuses the request, the API can try another model and return a single response. The feature is in beta on the Claude API and on Claude Models on Google Cloud (Anthropic managed). Batch requests and Microsoft Foundry requests can't use it.

Because several attempts collapse into one response, a developer needs a way to reconstruct what happened.

**Which models ran?** The response's `usage.iterations` is the record. It lists every model that ran, in the order the attempts took place, so reading it from start to finish retraces the request's path.

**Why was the request handed over?** Read the `fallback` blocks in the response. They give the category of each refusal. A turn can lack such a block even though a fallback model answered: sticky routing sent it straight to that model, and no model declined. A `fallback_message` entry identifies that turn.

**Which models could have been used?** This answer lives on the model, not on the response. Retrieve the model while sending the `server-side-fallback` beta and read `allowed_fallback_models`:

```text
GET /v1/models/claude-opus-5-5
```

The list holds the models that Claude Opus 5.5 is permitted to fall back to. An entry in `fallbacks` that names a model outside the list fails with a 400 `invalid_request_error`, as does an entry naming the requested model itself or a model you can't access.

The first two sources describe a request after it has run. The third can be consulted before any request is sent.